Deploy verification and feedback resolution are two patterns that Anthropic reported on April 14, 2026 among early users of API routines, the Claude Code automations triggered by API calls. In deploy verification, the CD pipeline posts after each deploy; Claude runs smoke checks against the new build, scans error logs for regressions, and posts a go/no-go to the release channel. In feedback resolution, a docs feedback widget or internal dashboard posts the report, and Claude opens a session against the repo with the issue in context and drafts the change.